# Decision guide: console block or `forceLoginOrgUUID` for Claude Desktop?

Organizations on the Enterprise Admin Console have two ways to keep personal accounts and other organizations' accounts out of Claude Desktop. Work through these questions.

**Does your console show the block at all?** Look under **Desktop sign-in** on the **Connection** page. **Block other accounts after a member signs in** and the **Allowed organizations** row appear only if your organization has ever enabled the switch or has a saved list. If they are missing, your choices are device management with `forceLoginOrgUUID` or tenant restrictions.

**Do you lack device management?** The switch works without it. Once a user has used Claude Desktop signed in to your organization, the app blocks other accounts for that computer login from its next start. Personal devices are included.

**Must the restriction be enforced?** Then the switch is not enough, because the person at the device can remove the block. Deploy `forceLoginOrgUUID`, set to your Claude organization's ID, through device management. Update to Claude Desktop 2.37337.0 or later first, since earlier versions ignore the admin console when the key is set.

**Will both be present?** The key wins. On a device that has `forceLoginOrgUUID`, its value applies in place of the switch and the **Allowed organizations** list.

**Does the device's managed profile restrict the deployment mode?** Neither the switch nor the list applies there, so put `forceLoginOrgUUID` in that profile.

**Do you need coverage beyond the desktop app?** The switch gives none. Signing in to claude.ai in a browser, the mobile apps and any other sign-in outside Claude Desktop fall outside the block, as do other computer logins on the same device.